A nightly job that runs on Claude Managed Agents needs a new session each night but the same agent throughout. The job reads an agent ID from wherever setup stored it (config, an environment variable or a database) and passes it as `agent` to `sessions.create()`. That ID came from one earlier `agents.create()` call. If the agent's configuration has to change, the existing agent is updated rather than replaced. This pattern is the agent lifecycle, summarized as create once, run many, update in place.